# Claude Code Questions and Answers: Diagnostics and Display

These answers cover what Claude Code versions 2.1.149, 2.1.152 and 2.1.153 added for diagnosing problems and controlling terminal output.

**How do I learn that my npm install isn't updating itself?**
Claude Code 2.1.153 added a one-time notice for the case where an npm global install can't auto-update. The fixes are listed by `/doctor`.

**Where can I see whether my latest update attempt worked?**
Run `claude doctor`. It began showing the result of the last update attempt in 2.1.153.

**Which features are using up my limits?**
The `/usage` command answers this. Version 2.1.149 gave it a per-category breakdown that covers skills, subagents, plugins and the cost of each MCP server.

**Will a feedback report cover something that happened before my context was compacted?**
Yes, from 2.1.149 onward. `/feedback` reports include the conversation that took place before context compaction, so problems from earlier in a long session are easier to triage.

**How can my status line script fit its output to the terminal?**
It can read the `COLUMNS` and `LINES` environment variables, which status line commands have received since 2.1.153. They were added so that scripts can size output to the terminal width. For example, this line prints the column count:

```bash
echo "width: $COLUMNS"
```

**Can I alter or suppress what the assistant prints?**
A hook can. The `MessageDisplay` hook event, introduced in 2.1.152, lets hooks transform or hide assistant message text as it is displayed.